A hackathon organizer is assembling a starter sheet. Teams may use any language, and last year half the first evening went to people pasting fragments that would not run. She needs one instruction that works for everyone calling the Claude API.

Every Anthropic SDK repository has an `examples/` directory of programs that can be run. That holds for all eight languages, so the sheet can say: open your language's repository, then `examples/`. Each name below follows `https://github.com/anthropics/`:

- Python: `anthropic-sdk-python`
- TypeScript: `anthropic-sdk-typescript`
- Java: `anthropic-sdk-java`
- Go: `anthropic-sdk-go`
- Ruby: `anthropic-sdk-ruby`
- C#: `anthropic-sdk-csharp`
- PHP: `anthropic-sdk-php`
- Rust: `anthropic-sdk-rust`

One footnote belongs on the sheet. The contents are not identical across languages: the refusal-fallback / `fallbacks` examples appear in seven repositories and are absent from Rust's.